An email-triage service labels each message with a few words. After moving to Claude Opus 5.6, its developer sees more billed output than those short labels seem to explain, and the responses contain no reasoning text.

Thinking accounts for tokens that aren't visible. Claude Opus 5.6 thinks on every request, and those thinking tokens are billed as output tokens even when their text isn't returned. They also count toward `max_tokens`, so the limit needs room for both thinking and the label.

To spend fewer, lower the effort level, the setting that controls how much the model thinks. The default is `medium`. This Python SDK call uses `low`:

```python
client.messages.create(
    model="claude-opus-5-6",
    max_tokens=16000,
    output_config={"effort": "low"},
    messages=[{"role": "user", "content": "..."}],
)
```

Disabling thinking isn't available, because Claude Opus 5.6 rejects `thinking: {"type": "disabled"}` with a 400 error.